The two-hop exchange is how an Azure Kubernetes Service (AKS) workload using Entra Workload Identity gets to call Claude. In the first hop, the workload redeems its projected Kubernetes service account token for an Entra-issued access token, using a federated `client_credentials` grant at this endpoint:

```
https://login.microsoftonline.com/<TENANT_ID>/oauth2/v2.0/token
```

In the second hop, it hands the Entra token to the Anthropic SDK as the identity token. The Anthropic federation rule evaluates that Entra-issued token and not the projected file.